**One of our Realize campaigns tanked on a particular day. Does the Realize Plugin go straight to root-cause analysis when I ask Claude about it?**

Not straight away. The optimize-campaign component of the Realize Plugin, in the Claude plugin marketplace, walks through 5 mandatory pre-checks first and routes the case only after them. RCA (root-cause analysis) is the route taken when something broke on a specific date, which matches your case. More broadly, optimize-campaign diagnoses a Realize campaign that is underperforming or that had a discrete performance event, and it prescribes fixes. Expect the pre-checks to come before the RCA step.